`print!("{text}")` writes each text delta, a fragment of streamed text, in the Claude API Rust SDK streaming example. It is followed immediately by `std::io::stdout().flush()?`, so the fragment is shown as it arrives. The example has `use std::io::Write;` at the top of the file. Both output statements sit inside the `text_delta()` check.

```rust
use std::io::Write;

while let Some(event) = stream.try_next().await? {
    if let Some(text) = event.text_delta() {
        print!("{text}");
        std::io::stdout().flush()?;
    }
}
```